With no project selected, a user of the planned Canopy app lands on a page of quick stats, recent activity, recent projects and their own assigned issues from every project. If there are no projects yet, "Create Project" is displayed prominently. That page is the home dashboard. To pick a project, the user opens a header dropdown, the project selector, which puts recently viewed projects at the top, filters by search and accepts arrow keys plus Enter. Both are specified in prompts/canopy/BUILD_PLAN.md in Anthropic's archived repository anthropics/riv2025-long-horizon-coding-agent-demo.